**Q: Reviewing a pull request that adds mid-chat effort drops to our InvokeModel service. It allowlists Claude Sonnet 5.5 and Haiku 5.5 and sets a beta header. Looks right to you?**

Both parts need fixing. For the InvokeModel API, listed as Amazon Bedrock (`bedrock-runtime`), per-message effort is in beta on six models: Claude Fable 5.2, Mythos 5.2, Fable 5.1, Opus 5.6, Opus 5.5 and Sonnet 5.6. The lone Sonnet entry is Claude Sonnet 5.6, and there is no Haiku entry, so the allowlist should drop both proposed models.

The opt-in also has to move out of the header and into the request body:

```json
{"anthropic_beta": ["mid-conversation-output-config-2026-07-01"]}
```

The change itself is a `role: "system"` message with empty `content` and the new level in `output_config.effort`.